Unsure why his results look wrong, a developer of a hiking-trip packing assistant wants to see which identity his terminal uses for the Claude API, when it runs out, and where it is stored. He is also tempted to gate his Makefile on the answer.

`ant auth status`, part of the `ant` CLI for the Claude API, answers the first three questions. It reports which credential source and profile won, the `expires` time of the token, and the `Config dir` that `ant` reads profiles from.

```sh
ant auth status
```

The Makefile idea should be dropped. The command only reports status, and its exit code is not a health check, so a line that branches on its success or failure is the wrong use of it. He reads the output himself when credentials behave unexpectedly.